Wen, a QA lead, has three worries at once. His aim of being promoted depends on other people's decisions, his colleagues' comments on his work contradict each other, and he cannot tell whether to stay in the job.

The webinar "DRI-ing Your Career" (DRI is short for Directly Responsible Individual), listed on claude.com for October 13, 2026, names three learning goals that line up with these worries. The first is to set a career goal that is genuinely in one's control, which the listing calls a "proximate objective", and to start planning it with a simple framework. The second is to get more out of feedback by telling what to act on from what to set aside. The third is to spot the signals that it is time to move on. Views expressed in the session belong to speakers Jean Hsu and Cate Huston, not Anthropic.